There are two accepted ways to start `messages` with a summary from on-demand compaction (Claude API beta, header `compact-2026-09-04`). One is a separate `assistant` message that holds the `compaction` block. The other makes the block the opening content block of whichever message comes first, `user` or `assistant`. In both layouts nothing that was summarized may precede it. A request that leaves even one summarized message in front of the block fails with status 400 and the error `compaction_block_misplaced`.